**Q: I'm new to the Claude Agent SDK. What can I use to keep my agent from running any tool it likes?**

The Claude Agent SDK controls tool use with permission modes, hooks, and declarative allow/deny rules. Permission modes, such as `default`, `acceptEdits` or `plan`, and the allow/deny rules define what is allowed automatically. Hooks run first on each tool request and can deny it outright. Calls that still need approval go to your `canUseTool` callback, the function you supply to decide them.

The rule options are `allowedTools` and `disallowedTools` in TypeScript, and `allowed_tools` and `disallowed_tools` in Python. These Python values auto-approve `Read` and `Grep`, apart from reads from network paths, and remove the `Bash` tool definition from the request:

```python
allowed_tools=["Read", "Grep"]
disallowed_tools=["Bash"]
```